**Resize before sending: the most reliable coordinate method**

Resizing before sending is the most reliable way to use pixel coordinates from the Claude API. Send the image at the size this Python function returns, then apply the returned coordinates as they are on that resized image. Scaling is needed only to mark the original. Use limits of 2576 and 4784 for Claude 4.7 and later models, and 1568 and 1568 for other models.

```python
import math

def resized_size(width, height, max_edge, max_tokens):
    def fits(w, h):
        return (math.ceil(w / 28) * 28 <= max_edge and math.ceil(h / 28) * 28 <= max_edge
                and math.ceil(w / 28) * math.ceil(h / 28) <= max_tokens)
    if fits(width, height):
        return width, height
    if height > width:
        h, w = resized_size(height, width, max_edge, max_tokens)
        return w, h
    aspect = width / height
    lo, hi = 1, width
    while lo + 1 < hi:
        mid = (lo + hi) // 2
        if fits(mid, max(round(mid / aspect), 1)):
            lo = mid
        else:
            hi = mid
    return lo, max(round(lo / aspect), 1)
```